**Q: Before I open a ticket: our Claude API request had `fallbacks` set and still came back refused, and nobody on the team can say why. What details will support want?**

Include two things: the request ID and the `stop_details` from the response. Those are what to send for any problem with server-side fallback, the beta (`server-side-fallback-2026-07-01`) that retries a refused request on another model.

A quick read of `stop_details` and `usage.iterations` may answer the question first. A `fallback_message` entry means a fallback model ran and also declined, so rephrase the request. If `recommended_model` names a model, that model was rate limited or overloaded, and you can send the request to it directly. Some refusal categories are never retried. If none of that explains it, send both items to support.